**Organizations excluded from Claude's file transfers**

File transfers with connectors (beta) let Claude send files to connected apps and save files from them, but some organizations can't use them. These include organizations that use HIPAA settings, zero data retention, customer-managed encryption keys, Access Transparency, or an IP allowlist; organizations whose default workspace keeps data outside the US; organizations set up for FERPA; and Claude for Teachers accounts. Sending files isn't available to organizations that allow inference hooks.